# Design note: a per-group skill usage dashboard

**Goal.** Show skill usage for each RBAC (role-based access control) group in a Claude Enterprise organization, using the Claude API endpoint `GET /v1/organizations/analytics/skills` and an API key with the `read:analytics` scope.

**Overview table.** One request with `group_by[]=rbac_group_id` breaks usage out by group. Grouped rows carry the requested dimension values as additional fields, and they paginate through `next_page` just as ungrouped responses do. The other supported groupings are `product` and `user_id`. An unsupported dimension returns 400.

```http
GET /v1/organizations/analytics/skills?starting_date=2026-02-01&ending_date=2026-03-01&group_by[]=rbac_group_id
```

**Drill-down.** Clicking a group sends `filter[]=rbac_group_id:{id}`. The id may be the tagged form (`rbac_group_...`), which responses and the spend-limits API emit, or a bare group UUID. The filter uses time-of-usage attribution: it matches users who held the group at any point during each covered UTC day.

**Decision 1: no total row built from groups.** Grouping attributes a user to every group they held at any point during each covered UTC day. A member of two groups counts in both, so the rows are not an exclusive partition and can sum above organization-level totals. The dashboard fetches its organization figure from an ungrouped request.

**Decision 2: take monthly values from the API.** With `starting_date` set, the endpoint runs in rollup mode and aggregates over the range. It sums addable counters across days but never sums a distinct count where that could double-count. Such a field is instead recomputed exactly over the window, approximated with typical error under 2%, or null. Creation-event counts, whose per-day values cannot overlap, are an exact per-day sum. Each field's description says which rule applies, and the dashboard must render nulls.